Logging only a status code leaves too little to send support when a Claude API request with thinking fails. The status says little on its own, since errors about modified blocks, signatures and display values are all 400 `invalid_request_error` responses. Capture the whole error message without shortening or paraphrasing it. From the same response, also save the value of the `request-id` header, and send both items together.